The manager of a community theater has never written a database query and has no plans to learn. He still wants to know which weeks sold best last season, and the volunteer who used to pull such figures has moved away.

Coupler.io, a plugin in the Claude marketplace on claude.com, addresses this case under the feature "Access data via natural language." According to its listing, users can analyze data without SQL, the query language for databases, or coding skills. They connect to hundreds of data flows and dashboards and get answers "just by asking like you'd ask your colleague."

For the theater manager, that means connecting his data through Coupler.io and then typing the question into Claude in the same ordinary words that he once used with the volunteer.